# Taking a TypeScript `options` object apart for Claude Managed Agents

Below is a Claude Agent SDK program's configuration in TypeScript. Each piece has a destination in Claude Managed Agents, which is in beta (header `managed-agents-2026-04-01`) and differs in parts on Amazon Bedrock.

```typescript
import { createSdkMcpServer, tool } from "@anthropic-ai/claude-agent-sdk";
import { z } from "zod";

const getWeather = tool(
  "get_weather",
  "Get the current weather for a city.",
  { city: z.string() },
  async (args) => ({
    content: [{ type: "text", text: `${args.city}: 18°C, clear` }]
  })
);

const options = {
  model: "claude-opus-5-6",
  systemPrompt: "You are a concise weather assistant.",
  mcpServers: {
    weather: createSdkMcpServer({ name: "weather", version: "1.0", tools: [getWeather] })
  }
};
```

**The zod shape.** `{ city: z.string() }` is shorthand, as is `{"city": str}` in Python's `@tool`. Managed Agents expects JSON Schema under `input_schema`, in an entry of the agent's `tools`:

```json
{
  "type": "custom",
  "name": "get_weather",
  "description": "Get the current weather for a city.",
  "input_schema": {
    "type": "object",
    "properties": {"city": {"type": "string"}},
    "required": ["city"]
  }
}
```

**The `createSdkMcpServer` call.** It exists to expose the function to the agent, and it has no successor. The entry above is the whole declaration.

**`systemPrompt`.** It merges with whatever the `CLAUDE.md` hierarchy contributed, producing one `system` string on the agent. C# and Go name that field `System`, and Ruby names it `system_`.

Larger programs often carry two more groups of options. `cwd` and `additionalDirectories` point at local paths, whose contents become files uploaded or mounted as session resources. `permissionMode` and `canUseTool` give way to a per-tool `permission_policy` of `always_allow`, `always_ask` or `auto`. When a call pauses for approval, the client answers with a `user.tool_confirmation` event. Under `auto`, a call that the server evaluates as safe runs without reaching the client.